Examining the full contents of an upload before it is stored takes an Owner's action: until **Send file content** is turned on, a Claude Enterprise organization's AI security server sees nothing more than metadata and sensitivity labels. Not every upload is examined either, as coverage extends to just some uploads on claude.ai. The check is performed on Anthropic's servers through the `file` event, and it belongs to file checks, a beta part of Inference hooks that needs **Check files** on.